A refactor across dozens of files can run for hours in Claude Code, longer than you can sit at the terminal, and Claude may need a decision from you partway through. Two features let you follow the task and reply from a phone or a browser. The one that leaves the work running on your computer is Remote Control, and the one that runs the work in a cloud VM is a cloud session. Since steering from a phone works with both, choose by what Claude has to reach and by whether your laptop will be closed.